A build engineer named Hye-jin looks after a test harness on Linux that isolates each test case by calling `unshare`. It works from her shell. Run through Claude Code, it dies at once:

```
unshare: unshare failed: Operation not permitted
```

Claude Code's Bash sandboxing is on, which means Claude's shell commands run in a sandbox that limits where they write and which hosts they reach. On Linux and WSL2, programs that create user namespaces can fail in a sandboxed command, and this message is one of the resulting errors.

The setting that addresses it is `sandbox.allowNestedUserNamespaces`. It comes with a serious warning: this setting can let code escape the sandbox. Hye-jin has to weigh that risk against getting the harness to run under Claude Code before she changes it.